**Got a `404` on a Claude message thread that existed a minute ago. Nobody deleted anything. Where do I look?**

Compare the `anthropic-user-profile-id` header on the failing request with the one on the thread's earlier requests. That header carries the `uprof_` ID of a user profile, the record for one end customer. If the conversation switched between a `passthrough` profile's ID (the type used for a company that buys API access from you) and a different ID or no ID, a request to continue the message thread returns `404`.

The SDK thread helper responds by replaying the conversation in a new thread. To avoid the switch, send the same `passthrough` ID on every request in the conversation, ideally from one shared place such as your gateway.